**What an eval is: a test for Claude models**

Five engineers asked which Claude model handles a task best will give five opinions. An eval replaces those opinions with a number, and a useful one can start small.

An eval is a test that models take. It has three parts: realistic inputs, the answer expected for each input, and a way to grade what each model returns. An input paired with its expected answer is a *case*. Each model runs your prompt on every input, and grading all of the cases produces a score.

Anything that grades an answer is a *grader*, whether it is code, a model, or a person. An *LLM judge* is one kind of grader: a second model that checks an answer and decides whether it is right.

A school exam is a close analogy, with you as the teacher and the models as the students. The teacher writes the answer key before anyone sits the exam. A scoring machine marks the multiple-choice section, as code compares a field with its expected answer. The essay goes to a teaching assistant with a grading guide, as a sentence goes to an LLM judge with a rubric. The teacher grades a few essays before trusting the assistant with the rest.

Claude Academy's Introduction to Evals course builds a minimum viable eval for Meridian, a fictional engineering consultancy, in six steps:

1. Choose a grader for each field.
2. Design the set of cases.
3. Write down the expected answers.
4. Set up the LLM judge for the free-text field, which for Meridian is the top risk.
5. Run the models and grade their answers.
6. Hand-grade a sample before trusting the judge.